**Show the sign-in button to everyone** is the second step in requesting Anthropic's review of sign-up from your connector, part of the signing in with Claude beta. It means making the Claude sign-in button on your login page visible to all visitors before you submit the request. The reason is return visits: people who sign up through the **Continue with Claude** dialog box need that button in order to sign in again.